Tomás, a junior front-end engineer at a travel booking company, has his credentials ready for Zoom's screen-sharing support feature but does not know what the first line of his code should be. The Cobrowse SDK API reference in the Zoom plugin for Claude, kept in Anthropic's knowledge-work-plugins repository, answers this under Initialization. The Zoom Cobrowse SDK is set up in JavaScript by constructing a `ZoomCobrowse` object from a config object:

```javascript
const cobrowse = new ZoomCobrowse(config);
```

The `config` argument carries options such as `sdkKey` and `token`. This line comes first because every method and event in the reference uses the resulting `cobrowse` object: Tomás will later call `cobrowse.startSession()` on it and attach listeners with `cobrowse.on(...)`.